**The Overview pane**

The Overview pane is the part of a Claude Code project where you see all threads at once, along with which of them need you. Threads are the separate worker sessions that Claude starts from the project conversation. The pane lists them by state, such as ready for review, waiting on you, and working. Projects, and with them the Overview pane, are in public beta on Pro, Max, Ultra, Team, and Enterprise plans.